More activities flagged for privacy impact assessment (PIA) escalation, stricter standard contractual clause (SCC) recommendations and a more conservative line on retention are the downstream effects that the `/privacy-legal:customize` skill gives as its example of shifting from middle to conservative. Those two levels, together with aggressive, are the choices for how the privacy-legal plugin in Anthropic's claude-for-legal repository approaches processor obligations, cross-border transfers and retention. The profile setting that records the choice is called risk posture.